**What happens when an Anthropic crawler meets a CAPTCHA**

If a site that Anthropic crawls presents a CAPTCHA, Anthropic makes no attempt to bypass it. The CAPTCHA case is an example of a wider principle in how the company gathers data from the web, which is that its bots respect anti-circumvention technologies. The bots covered by that principle are the three that Anthropic uses to access web content: ClaudeBot, Claude-User and Claude-SearchBot.